A Claude API telemetry destination does not need to be enabled before it is checked, because a disabled destination can be tested too. Running the check has no effect on the destination's configuration, does not move its `state`, and does not alter `delivery_health`, the record of its most recent delivery results. The beta call with these properties is `POST /v1/organizations/telemetry_destinations/{destination_id}/test`.